A bioinformatician has a FASTA file of designed miniproteins and wants one table describing each sequence's charge, hydrophobicity and trouble spots. The binder-gauntlet skill in Anthropic's anthropics/life-sciences repository bundles a script for this, `scripts/sequence_profile.py`, reached at `${CLAUDE_SKILL_DIR}/scripts/sequence_profile.py`. It uses only the Python standard library. Input is one sequence or many, supplied as a FASTA file or with `--seq`. Output is one row per design, as CSV or, with `--json`, as JSON. Each row covers size, pI and net charge, GRAVY, A280 measurability, cysteines, liability motifs with their positions, hydrophobic and charged windows, and candidate protease sites. This forms the sequence-level table for Part B of the skill, which is the developability profile of each design.